**`id` and `filename` in Claude-generated file metadata**

`id` and `filename` are string fields returned by the Claude Compliance API endpoint `GET /v1/compliance/apps/chats/generated-files/{claude_gen_file_id}`, which describes a file that the assistant created via tool use. The `id` field holds the opaque generated-file id, for example 'claude_gen_file_abc123'. The `filename` field holds the display name of the generated file.